# Zoom Cloud Recording File Types Compared

A Zoom cloud recording can come with files in several formats, each identified by its `file_type` value. The Recording & Transcription guide, part of the partner-built Zoom plugin for Claude in anthropics/knowledge-work-plugins, lists six of them.

| File type | Extension | Contents |
|---|---|---|
| MP4 | .mp4 | Video recording (active speaker or gallery) |
| M4A | .m4a | Audio-only recording |
| CHAT | .txt | Chat messages |
| TRANSCRIPT | .json | JSON transcript with timestamps |
| VTT | .vtt | WebVTT captions file |
| TIMELINE | .json | Meeting timeline events |

**MP4 against M4A.** These are the two media files. Anyone who needs the picture takes the MP4, which shows either the active speaker or the gallery view. The M4A carries sound alone.

**TRANSCRIPT against VTT.** The TRANSCRIPT file is a timestamped transcript stored as JSON, whereas the VTT file holds captions in the WebVTT format. Their extensions, .json and .vtt, reflect that difference.

**CHAT against TIMELINE.** Chat messages are saved under the CHAT type as a .txt file. Events on the meeting's timeline are saved under the TIMELINE type as a .json file.

For three of the six types, MP4, M4A and VTT, the extension repeats the type name in lowercase. The other three differ, because CHAT uses .txt while TRANSCRIPT and TIMELINE both use .json. Since those last two share an extension, the extension alone cannot show whether a JSON file is a transcript or a timeline, and the file type is what separates them.